# Worked example: checking a Zoom webhook signature

The partner-built Zoom plugin for Claude, in the anthropics/knowledge-work-plugins repository, includes a Team Chat samples reference that analyzes 10 official Zoom sample applications. It reports that all of them verify webhook signatures. A webhook is the HTTP request that Zoom sends to a chatbot's server after a user action.

```javascript
function verifyWebhook(req) {
  const signature = req.headers['x-zm-signature'];
  const timestamp = req.headers['x-zm-request-timestamp'];
  const message = `v0:${timestamp}:${JSON.stringify(req.body)}`;

  const hash = crypto.createHmac('sha256', SECRET_TOKEN)
    .update(message)
    .digest('hex');

  return signature === `v0=${hash}`;
}
```

**Step 1.** The function reads two request headers: `x-zm-signature` holds the signature, and `x-zm-request-timestamp` holds the timestamp.

**Step 2.** It joins `v0`, the timestamp and the stringified request body with colons.

**Step 3.** It computes an HMAC, a hash keyed with a secret, using SHA-256 and `SECRET_TOKEN`, and encodes the digest as hex.

**Step 4.** The check passes only when the signature header equals `v0=` followed by that digest. The signed message begins with `v0:`, while the expected signature begins with `v0=`.

The samples' shared error-handling pattern calls this function inside a try/catch in the Express `/webhook` route. Success produces status 200 with `{ success: true }`. A caught error is logged with `console.error`, then answered with 401 and `{ error: 'Invalid signature' }` if its message includes "signature", or with 500 and `{ error: 'Internal server error' }` otherwise.

The same reference warns that some samples may use deprecated patterns, one of which is hardcoded credentials such as `const CLIENT_ID = 'abc123'`. Its replacement reads the value from an environment variable: `const CLIENT_ID = process.env.ZOOM_CLIENT_ID`.